# How to add a slash command with a Claude Code mod

A slash command in a Claude Code mod takes two JavaScript hooks: one registers it and one answers it. These steps build `/standup`, which accepts an optional number of days.

**1. Register the command in `session.start`.**

```javascript
on('session.start', async ($, e, next) => {
  await $.command.register({ name: 'standup', description: 'Summarize what changed today', argumentHint: '[days]' })
  return next(e)
})
```

The user sees both strings. Typing `/` opens the command list, where `/standup` appears with its `description`. Typing the command and then a space shows the `argumentHint` in the prompt, as `/standup [days]`.

**2. Handle `command.run` for that name.**

```javascript
on('command.run', { command: 'standup' }, async ($, e) => {
  return { text: 'Summary for the last ' + (e.args || '1') + ' day(s): ...' }
})
```

The second argument, `{ command: 'standup' }`, is a matcher that limits the hook to `/standup`, so other commands never reach it. The handler doesn't call `next`, since the command has no behavior beyond what the mod supplies.

**3. Read the arguments.** `e.args` holds whatever was typed after the command name. When nothing was typed it is an empty string, which is why the handler falls back to `'1'`.

**4. Run it.** With `/standup 3`, `e.args` is `3` and the hook returns `Summary for the last 3 day(s): ...`. The transcript prints that text after the plugin's name, and Claude reads it too unless it is hidden from Claude. A command that has nothing to print, such as one that only opens a pane, returns `{}` instead.